Claude Code, Claude Desktop and Visual Studio Code share a role when they work with Model Context Protocol (MCP) servers. Each is an application that creates MCP clients, one per server, and coordinates and manages them, whether there is a single client or several. The name that MCP gives to the AI application playing this coordinating role is the MCP host.